**Worked example: Claude extends a four-tab SaaS revenue model**

In Claude Academy's inherited-spreadsheet example, a finance user uploads a revenue model built by a departed colleague, Marcus, and asks Claude to explain it and project Q1 through Q3 2026.

**What Claude uncovered.** Three pieces of logic were undocumented or only partly explained:

- `(Beginning + Ending)/2 * ARPU` multiplies average revenue per user (ARPU) by an averaged customer count, because customers who join mid-quarter bring in only partial revenue. Nothing in the file said so.
- Actual headcount in 2025 refers to the number required in the prior quarter, which models a hiring delay. An existing comment mentioned the lag but not why it matters for forecasting.
- `MAX(Operating Income, 0)` stops a loss from producing negative tax, an edge case that is easy to overlook.

**What stayed intact.** All 348 original formulas and cross-sheet references survived, as did the Legend tab, Marcus's cell comments and the color coding.

**What was added.** Q1 2026 through Q3 2026 went into columns J through L on every tab. A "Trend" column received sparklines, which are miniature charts placed beside the data:

| Metric | Sparkline type | What it shows |
|---|---|---|
| Customer counts | Line | Q4 spikes and Q1 dips |
| Revenue | Column | Seasonality through bar height |
| Margins | Line with high/low markers | Best and worst quarters |

A further column, "vs Q1'24", reported growth from that baseline quarter: total customers +100% and revenue +96%. To check the result, Claude suggested changing Enterprise churn in the Assumptions tab and watching the change cascade through all tabs.